Every company named in a funding digest's key takeaways or notable deals needs a logo, and S&P Global's funding-digest skill produces them locally in two tiers. A brand icon from the `simple-icons` npm package is preferred; when none exists, the `sharp` library renders a logo from the company's initial. The returned `source` field records which tier was used, as this core logic shows:

```javascript
    const icon = findSimpleIcon(companyName);
    if (icon) {
        await simpleIconToPng(icon, outPath);
        return { path: outPath, source: 'simple-icons' };
    }

    // Tier 2: Generate initial-based fallback
    await generateInitialLogo(companyName, outPath);
    return { path: outPath, source: 'initial-fallback' };
```

Step 6 of the skill, in the anthropics/financial-services repository, wraps this in the function `fetchLogo`.